A coding assistant that runs on both Claude Sonnet 5.5 and Claude Haiku 5.5 has two topics to read about in each model's Anthropic prompting guide: verification on coding tasks and mid-turn user messages. If the Haiku side was upgraded from Claude Haiku 4.5, there is more to review, including system prompt adherence in chatbots, early stopping in long agent prompts, JSON output with your own tools, and search. Those four differences are described in "Prompting Claude Haiku 5.5."